**When a cached MCP list goes stale**

A Model Context Protocol (MCP) client should stop trusting a cached list as soon as a `list_changed` notification comes in, including when time remains on the list's TTL (time to live). More generally, the client takes its caching guidance from hints that arrive with the results, following the definitions in the specification's caching utility. In MCP version 2026-07-28, `resources/read` results, `server/discover` results and list results like `tools/list` all include these hints, which are named `ttlMs` and `cacheScope`.